Dmitri runs a multi-tenant MCP server that POSTs order updates to whatever URL a customer registers. He worries that someone will register a stranger's address and use his server to bury it in traffic.

The MCP Events Extension (SEP-3415, created 2026-10-05, status Final) addresses this by making endpoint verification mandatory before webhook delivery is activated. Verification is a consent handshake with the callback URL, the pattern that WebSub, SNS and Event Grid use. It bounds attacker-induced traffic to one POST per `(principal, victim-url)`, where the principal is the authenticated MCP identity that subscribes. HMAC signatures alone would not help, since the victim would still receive every POST.

When Dmitri caches verification results, the cache is scoped per `(principal, url)`. One principal's successful verification therefore does not waive the challenge for another principal who names the same URL.